**Why a message to a headless Claude Code worker expires after five minutes**

A message from another Claude Code session can sit undelivered in a `claude -p` worker and then come back to its sender as expired. This happens when Claude Code's default inbound rule, based on the two sessions' permission modes, holds the message for approval and the non-interactive session has no dialog in which to ask. Changing the mode or settings in time so that the message is allowed gets it delivered; otherwise it is dropped, with the expiry reported only to a sender Claude Code can reach. The waiting period, five minutes unless changed, is the `dialogExpiry` deadline.